**Q: I assumed the Masjidbox plugin for Claude just calculates prayer times for every mosque with one generic formula. Is that how it works?**

A: No. According to its listing in the Claude marketplace, the Masjidbox plugin takes the times from the masjid (mosque) itself. Calculation is the fallback, used when the masjid publishes no times, and it then follows that masjid's own method. The listing also states that every answer says which of the two was used. You can therefore tell whether a time you are shown came from the masjid or was calculated with its method.